**During a traffic spike our Claude requests were rate limited, and the second model in our config never got a single call. Is fallback broken?**

Nothing is broken. Server-side fallback (a Messages API beta, header value `server-side-fallback-2026-07-01`) responds to refusals, meaning cases where a safety classifier declines the request. It isn't a failover mechanism for availability problems. When the first model hits a rate limit, is overloaded, or returns a server error, that error reaches your app as usual and no fallback model is tried.

Rate limits matter in one other place. Each attempt counts against its own model's limits, and if the fallback model has no room after a refusal, you get the refusal. Size that model's limits for the refusals you expect.